**I'm a Claude Tag admin, so I thought I could delete any Bundle in claude.ai. Is there an exception?**

There is one. Organization owners and Claude Tag admins both create, edit, and delete Claude Tag Bundles in claude.ai, but a Bundle that a channel rule applies can be deleted only by an organization owner. A channel rule applies a Bundle to channels by name. If yours has one, ask an owner to delete it.

Two other roles have narrower rights: channel managers and on-call members can make limited changes to some Bundles. These roles also tell you whom to ask when the Claude Tag API (beta, Claude Enterprise organizations only) can't change a Bundle's contents.